Dana runs academic support at a law school and wants to tell a workshop of first-years what a study tool's setup conversation will ask, so they can arrive prepared.

For the law-student plugin in Anthropic's claude-for-legal repository, that conversation is the cold-start-interview skill, run as `/law-student:cold-start-interview`. It walks through five parts, numbered from zero:

- **Part 0** covers who is using the plugin (student, grad or other) and what is connected, including document storage availability.
- **Part 1** is "where you are".
- **Part 2** is "how you learn", the choice between drill-me and explain-to-me.
- **Part 3** is "strong/shaky/avoid".
- **Part 4** is the materials intake, which targets 10 to 20 items.

Dana can tell students to think about their learning style and weak areas in advance, and to collect outlines, graded essays, old exams and syllabi for Part 4.